An IT coordinator at a furniture maker, Hana keeps an inventory of the tools her colleagues add and the addresses those tools talk to. The sales team has asked to add Windsor.ai for CRM, a Claude marketplace plugin for reporting on and updating customer relationship management (CRM) systems, and she needs to fill in its row.

The answer is under "What's included" on the plugin's listing. The plugin comes with a connector, the part that links Claude to an outside service, named Windsor Crm, and it connects to `mcp.windsor.ai`. Hana can write down that name and that address. The connector sits alongside the plugin's skills, slash commands and agent, and the plugin works with HubSpot, Salesforce, Pipedrive, GoHighLevel, Zoho CRM and ActiveCampaign through Windsor.ai.